**Why promoting a plugin version was refused**

With content scanning enabled, the Claude Enterprise Plugins API may reject a request to make a version the one members are served. A scan still `processing` produces `409 scan_pending`. A `completed` scan assessed `fail` or `unknown` produces `400 scan_failed`, as does an `errored` scan whose `reason` is anything but `scan_unavailable`. Those same states withhold the plugin from members while that version is served. Versions never scanned (`null`) or `completed` with `pass` or `warn` are accepted and not withheld. All of this is read from the version's `content_scan`.